Zero data retention (ZDR) is a data handling option on Claude Platform for which token counting is eligible. The eligibility carries a condition: restrictions apply to Covered Models. Token counting is the feature that counts a message's tokens before the request is sent, and its ZDR status applies to the `/v1/messages/count_tokens` endpoint. Its full status reads "Eligible (restrictions apply to Covered Models)."